# Where sessions turn up in the Compliance API's chat and project endpoints

Developers reading claude.ai chats and projects for a Claude Enterprise organization meet the word "session" in three places.

**Inside newer projects.** A classic project is a bundle of chats. A project in the new projects experience works differently: it is a single continuing conversation in which Claude coordinates related work and opens one thread per task. The Compliance API represents its contents as remote sessions. The field name `chats_count` stays the same, but for these projects it reports the number of sessions and goes no higher than 5,000. Such projects have IDs starting with `chan_`, against `claude_proj_` for classic ones, and the endpoints that read a project by ID take either form. Treat the ID as opaque and check `is_coordinated` to learn the kind, where `true` means the new projects experience.

**When a user deletes a project.** The outcome depends on the kind:

| Kind | What the API shows afterward |
| --- | --- |
| Classic | The project is still listed, with `deleted_at` set |
| New projects experience | The project and its files are no longer returned, and its sessions are deleted along with it |

**When Delete chat runs.** In the unified Claude experience, a chat can continue in a session in the cloud and still comes back from the API as one chat. Delete chat, which needs the `delete:compliance_user_data` scope and can't be undone, removes the cloud sessions started for that chat. Its reach ends at that first level. Suppose a chat started session A, and session A started session B. Deleting the chat deletes A and leaves B.